Design and Slides in Claude Desktop on third-party (3P) produce designs and decks that don't load images, fonts, or scripts from the web inside the app. Their exported HTML files can load such content when someone opens them in a browser. Links follow separate rules. In 18.57950.0 or later, links in designs and decks open in the user's web browser. In 20.10192.0 or later, a link to another of the user's designs or decks opens in Claude Desktop instead.